A port scan from a home connection finds nothing, so a developer at a car wash chain concludes that the server controlling wash programs can skip sign-in. Only Claude's traffic should ever arrive there.

That conclusion doesn't hold for an MCP tunnel in Claude Enterprise. Anthropic restricts tunnel access, which stops callers on the internet. A system located between Anthropic and your proxy can still send its own requests to the proxy despite that restriction.

Encryption doesn't close the gap. In the tunnel's TLS session, Anthropic verifies your proxy's certificate, but the session doesn't prove that a request comes from Anthropic. Each MCP server behind the tunnel must therefore authenticate its callers. For the wash-program server, require OAuth sign-in, the layer that protects MCP tools against unauthorized use by traffic that has already reached the server.